Keeping agent creation out of the hot path is the goal when structuring Claude Managed Agents (beta) code. A normal run does two things: it reads a stored agent ID and starts a session with `sessions.create()`. The ID can be kept in a secrets manager, an environment variable or a config file. Whatever writes it there, either a setup script or a Python block guarded by `if agent_id is None:`, is where `agents.create()` goes.